A Claude Opus 5.5 session that pauses before 5% or 10% of its turns had a cheaper option than the 1-hour prompt cache in Anthropic's triage measurement, saving 8% to 18%. The same option lost when every turn followed a pause, and lost more as waits lengthened: 4% to 6% extra at 6 minutes, 9% to 10% at 20 minutes, and 56% to 58% at 45 minutes. The option is the keep-alive request, a call with `max_tokens: 1` that refreshes the 5-minute cache.